**Review comments on a team checklist for unattended Claude Code runs**

The proposed checklist read:

> 1. In the prompt, remind Claude to lint and type check its edits.
> 2. In the prompt, remind Claude to run the tests.
> 3. When the run finishes, ask the same session to look over its work.

**Comment on items 1 and 2.** Both depend on whoever writes the prompt remembering the reminder. Move these checks into Claude Code hooks, which fire on every run whether or not anyone thought to ask. For item 1, a post-tool-use hook can lint and type check after every edit. For item 2, a stop hook can run the tests and refuse to end the turn if they fail. Have each hook finish with `exit 2` when its check fails, because that exit code passes the failure directly back to Claude, which reads it and makes the fix unprompted.

**Comment on item 3.** The session that built the code is the wrong reviewer, because it carries the reasoning that produced the approach, including anything it talked itself past. Replace it with a fresh session or a sub-agent that has no memory of how the code was built. With no stake in the approach, that reviewer finds problems the original run rationalized away.

**Suggested rewrite:**

> 1. A post-tool-use hook lints and type checks after every edit.
> 2. A stop hook gates the turn on passing tests.
> 3. A fresh session or sub-agent reviews the changed code on anything that matters.